A climate modeler could reach her university's compute cluster over SSH from Windows without trouble, yet she couldn't add the same host in the Linux version of the Claude Science app, which she ran in Ubuntu under Windows Subsystem for Linux (WSL).

Under WSL, Claude Science reads the SSH settings in Ubuntu's `~/.ssh`, not the ones in Windows, so her Windows configuration was invisible to it. The fix has three steps:

1. Copy the host's entry from `C:\Users\<you>\.ssh\config` into Ubuntu's `~/.ssh` folder.
2. Copy the host's key file into the same folder.
3. Run `chmod 600` on them.

This applies to the standalone Claude Science app, which has closed. Access ended on December 16, 2026 (January 8, 2027 for Enterprise), and Claude Science is now in Claude.